**New to this: our key lives in Azure Key Vault. Which details do I need to collect so Claude Platform can use it, and where do they go in Python?**

Gather three values: the vault URI, the key name, and the vault's tenant ID. They go in `provider_config`, next to `"type": "azure"`, when you create the external key, which is the Admin API's registration of your customer-managed encryption key (CMEK):

```python
client = anthropic.Anthropic()

external_key = client.organization.external_keys.create(
    display_name="<friendly-name>",
    geo="us",
    provider_config={
        "type": "azure",
        "vault_uri": "https://<vault-name>.vault.azure.net/",
        "key_name": "<key-name>",
        "tenant_id": "<tenant-id>",
    },
)
```

You also choose a display name for `<friendly-name>`. Before running the code, set `ANTHROPIC_AUTH_TOKEN` to an access token with the `org:admin` scope and unset `ANTHROPIC_API_KEY`.